**Q: New here. An older tip says `ctrl+l` clears the transcript view in Claude Code's fullscreen mode. Is that still what 2.1.280 does?**

No, that tip describes a behavior that was taken back. Claude Code 2.1.260 made `ctrl+l` and `cmd+k` clear the transcript view in fullscreen mode. Version 2.1.280 reverted the change, and the two shortcuts went back to redrawing the screen. The tip was accurate starting with 2.1.260, but in 2.1.280 pressing either key combination in fullscreen mode gives you a redraw in place of a cleared transcript view.